One column by default, two columns from 768px (tablet and up) and three from 1024px (desktop): that was the progression of the feature cards in a generated product landing page. The `.feature-grid` rule began with `display: grid` and `grid-template-columns: 1fr`, and media queries at `min-width: 768px` and `min-width: 1024px` changed the value to `repeat(2, 1fr)` and `repeat(3, 1fr)`. The header stayed in place through `position: fixed; top: 0; width: 100%; z-index: 100`, and the page head carried `<meta name="viewport" content="width=device-width, initial-scale=1.0">`. Claude.ai produced this code, which Anthropic printed on October 10, 2025 in "Build responsive web layouts".